# Troubleshooting: an `isinstance` branch stops matching SDK objects on `anthropic` Python SDK 1.x

**Situation.** A logging helper serves both the event hooks on the `http_client` passed to the SDK and the handler for `APIStatusError`. After the upgrade from 0.x to 1.x, its response branch is skipped.

```python
import httpx

def log_headers(obj):
    if isinstance(obj, httpx.Response):
        print(obj.headers)
```

**Cause.** SDK 1.x is built on `httpx2`, a fork of `httpx`, and the HTTP objects it hands out are `httpx2` types. That covers `APIStatusError.response`, `APIConnectionError.request`, `.http_response`, `.headers` and `.url` on raw and streaming responses, and the `request` and `response` arguments given to event hooks. The check above still names the old class.

**Fix, when migrating by import edits.**

```python
import httpx2

def log_headers(obj):
    if isinstance(obj, httpx2.Response):
        print(obj.headers)
```

The `obj.headers` line is untouched because the `httpx2` types have identical attributes. Code that only reads attributes from these objects needs no edit.

**Related places to inspect.**

- Checks and annotations on the other three outgoing names: `httpx.Request`, `httpx.Headers` and `httpx.URL` become `httpx2.Request`, `httpx2.Headers` and `httpx2.URL`.
- Hook signatures: a parameter annotated `request: httpx.Request` or `response: httpx.Response` moves to the `httpx2` class, while the attribute reads in the hook remain.
- Low-level calls through `client.get/post/...`: `cast_to=httpx.Response` from 0.x corresponds to `cast_to=httpx2.Response`, again with the same attributes.